Two weeks into the job, a junior analyst at a fitness app company is asked to check Claude's write-up of the workouts table. He is unsure how the columns ought to be laid out and how many example queries count as enough.

Both points are settled by the Reference File Standards of the data-context-extractor skill, which is part of the data plugin in Anthropic's anthropics/knowledge-work-plugins repository and generates company-specific data analysis skills. In table documentation, Key Columns is a table that lists four things for each column: column name, type, description and notes. Sample Queries covers 2-3 common query patterns. He can therefore confirm that the column table has those four fields and that two or three typical queries appear. These items sit alongside Location, Description, Primary Key, Update Frequency and Relationships in the same table documentation.